To check whether a patch for a Claude-powered app fits in an ordinary hill-climbing round, ask whether all of its edits follow from the same idea about why eval cases fail. If so, it ships as one patch and is later kept in full or reverted in full, even when it touches many locations. That is what "one change" means. If the edits chase separate causes, they share a round only in the breadth pass, which exists for gaps individually too small for the eval to measure.